**Troubleshooting: the GitHub token on a Managed Agents session needs replacing (Java SDK)**

*Situation.* A Claude Managed Agents session was created earlier with a GitHub repository mounted as a session resource, and the GitHub token given at that time has to be swapped for a new one.

*Which credential is it?* The GitHub integration involves two. The GitHub MCP credential sits in a vault, a credential store linked to the session with `.addVaultId(vault.id())`. The mounted repository has its own token, a `ghp_...` value for example, stored in the resource's `authorizationToken`. This entry covers the second one.

*Fix.* The token can be rotated on the existing session by updating the resource. That takes two beta calls: one to find the resource ID and one to send the new token.

```java
import com.anthropic.models.beta.sessions.resources.ResourceUpdateParams;

var listed = client.beta().sessions().resources().list(session.id());
var repoResourceId = listed.data().get(0).asGitHubRepository().id();

client.beta().sessions().resources().update(repoResourceId, ResourceUpdateParams.builder()
    .sessionId(session.id())
    .authorizationToken("ghp_your_new_github_token")
    .build());
```

The `list` call takes the session ID and returns that session's resources. An entry from `data()` is converted with `asGitHubRepository()`, and `id()` on the converted value yields the resource ID. This code reads entry 0, which suits a session whose one resource is the repository.

*Check the IDs.* The two identifiers go in different positions in the update. The first argument of `update(...)` is the resource ID. The session ID is passed within `ResourceUpdateParams`, through `.sessionId(...)`. That class is imported from `com.anthropic.models.beta.sessions.resources`.